Version 2.2 of the Individual Contributor License Agreement (CLA) for k12-teacher-skills applies to Contributions both present and future that a Contributor submits to Anthropic, PBC. The agreement sets out a commitment in return. Anthropic shall not use those Contributions in a way that is contrary to the public benefit, or in a way inconsistent with its bylaws in effect at the time of the Contribution.